`high` is the API default effort level for Claude Fable 5.2 and the recommended starting point, since most of the gain in capability is already present at that level. It sits in the middle of five supported levels, with `low` and `medium` below it and `xhigh` and `max` above. Effort is the parameter that controls thinking depth on Claude Fable 5.2, where adaptive thinking is always on.